# Lab notebook: recipe extraction as JSON on Claude Sonnet 5.6

Setup: an official OpenAI SDK pointed at the Claude API through the OpenAI SDK compatibility layer, model `claude-sonnet-5-6`. The goal was JSON describing a recipe, requested with `response_format`, the field that sets the output format.

**Run 1.** I set the format to `json_object` and got a 400 error. The layer takes one form only, `json_schema` with `strict: true`, and `text` is rejected the same way.

**Run 2.** After switching to `json_schema`, another 400 arrived. My schema carried `x-order`, a custom keyword that our form builder adds. Keywords outside JSON Schema are refused on every model except Claude 5.5 and earlier, so I stripped it.

**Run 3.** A third 400 came from `nullable` on the `nutrition` object. `nullable` is the exception among non-standard keywords: it is accepted on strings, numbers, booleans, arrays and enums. It fails on objects, next to `anyOf`, `allOf` or `$ref`, and anywhere inside `allOf`. I moved it onto the number fields within `nutrition`.

**Run 4.** The request went through and ended with `finish_reason: "length"`. JSON from such a response can be cut short or absent, so I discarded it and resent with a higher `max_completion_tokens` (raising `max_tokens` is the alternative).

**Run 5.** The finish reason was `"length"` again, which is the signal to quit resending. Models later than Claude 5.5, Sonnet 5.6 among them, can also use this value to report a response that doesn't match the schema. Comparing prompt and schema, I found the prompt asked for `servings` while the schema named the key `yield`. The next step is to make both ask for the same keys and values.